A developer maintains a contract-review assistant built on Claude Managed Agents, where an agent is a saved, versioned configuration holding the model, system prompt and tools. Her agent names its model with a plain string, `"claude-opus-5-6"`, and she wants to choose how hard it works on long agreements. She has been adding "try harder" sentences to the system prompt because a string leaves no place for a setting.

The setting she needs is the effort level. On a Managed Agents agent, `model` can be either a bare string or an object, and only the object form has room for `effort`. She replaces the string with an object that holds the model ID and the level:

```json
{
  "name": "Contract reviewer",
  "model": {"id": "claude-opus-5-6", "effort": "high"}
}
```

`effort` sits inside `model`, next to `id`. The `model` field itself is a top-level field of the agent.